**`managed-settings.d/` in Claude Code**

`managed-settings.d/` is a drop-in directory that Claude Code 2.1.83 added on March 25, 2026. It was introduced alongside `managed-settings.json`, the file that carries organization policy for Claude Code. With the directory in place, separate teams could each deploy an independent policy fragment, and Claude Code merged those fragments alphabetically.